The Supplemental Anthropic Interviewer Privacy Policy, which applies to participants in Anthropic research studies, surveys, or interviews, allows Anthropic to publish or otherwise make available findings and responses from its research. The published material is in aggregated, de-identified, or anonymized form. The research in question includes research into how Anthropic's Services are used and AI safety research.